**Q: I finished chatting with Claude about my class for the teaching AI Fluency course. Do I have to re-explain everything in the next lesson's conversation?**

No, provided you complete the last step of "Mapping Your Teaching Context," the Lesson 1 exercise in Claude Academy's course on teaching AI Fluency. Ask the AI, whether Claude or another assistant, to synthesize your discussion into a structured summary, which becomes your teaching context document. Review it to make sure it captures all the essential elements, and then save it. Whenever you start a new teaching conversation with your AI partner, such as the ones in lessons 2 and 3, reuse the document to establish context quickly.